A podcast-hosting company's storage service reads an incoming audio file, stalls while it writes to a slow disk, and answers only after lengthy processing. Files that users send from Claude keep failing, and the site reliability engineer wants the exact deadlines.

Uploads to a Claude connector (one added from the Connectors Directory) use the experimental MCP extension File Uploads and Downloads, `io.modelcontextprotocol/files`. The storage that receives the file has three time limits, and exceeding any of them fails the upload:

* **Receive and respond**: within the longer of 80 seconds, or 30 seconds plus 1 second for each 4 MiB. A 400 MiB episode gets 130 seconds, and a small clip gets 80.
* **Respond after the last byte**: within 60 seconds, time that also counts toward the total above.
* **Pause in reading**: no more than 30 seconds.

The engineer measures both the disk stall and the processing delay against these numbers.